To let Claude Office add-in users run admin-provisioned skills while stopping them from making their own, an admin adds `skills.authoring` to the comma-separated `disabled_features` key. This shuts off the skill editing UI, `/skillify`, the create/update tools, and `.skill` upload including drag-drop. Response feedback has a separate switch: removing thumbs up/down and the follow-up prompt that goes with them is done by listing the slug `thumbs`.

```bash
disabled_features='skills.authoring,thumbs'
```